Members who have not made a choice about Auto-join in Claude Meetings can have it preselected and offered to them, depending on an organization setting. A change to that setting is visible in the Claude Compliance API: `GET /v1/compliance/activities` returns a `ClaudeOrganizationSettingsUpdated` activity whose `updates` include the state before (`previous_value`) and after (`current_value`), each an optional boolean that can be null. This entry follows the `ClaudeMeetingsAutoJoinDefaultEnabled` schema and has the `type` `claude_meetings_auto_join_default_enabled`.